Step 2, Clinical Protocol Foundation, of the clinical-trial-protocol Claude Code skill (in Anthropic's anthropics/healthcare repository) starts by reading. It takes in the intervention metadata and the clinical research summary, then the NIH template and shared guidance. Next it generates a formal title page with regulatory identifiers and synthesizes content specific to the intervention for Sections 1-6. Finally it writes the title page and those six sections to a newly created waypoint file, a file the skill uses to save progress, and creates a protocol metadata tracking file.